Thumbs-up clicks are the only sign of customer mood that a mattress retailer collects from its Claude API support chatbot. The developer cannot tell whether a shopper upset about a late delivery left calmer or angrier. Two business impact metrics for a Claude support chatbot look at customer feeling from different angles.

Sentiment maintenance assesses Claude's ability to keep or improve customer sentiment over the conversation. Run sentiment analysis tools on the beginning and the end of each conversation and compare the readings. The goal is maintained or improved sentiment in 90 percent of interactions.

Customer satisfaction score (CSAT) measures how satisfied customers are with the chatbot interaction, usually through a survey after the chat. The goal is 4 out of 5 or higher. For the late-delivery shopper, the first metric shows the change in tone and the second records the shopper's own rating.